A `search_result` block with only one text block in its `content` array has a single citable unit. In the Claude Messages API, search result citations cover whole text blocks, so every citation of such a result returns the complete text in its `cited_text` field. If authentication rules and rate limits are combined in that one block, a citation supporting a sentence about authentication also includes the rate limit wording.